Dependencies in a car-wash booking assistant haven't been touched for months. It has a Claude SDK for direct calls and an orchestration framework that adjusts each request according to the model's name. The developer wonders which packages need a bump for Claude Opus 5.6.

Possibly both. The SDK's named constant for Claude Opus 5.6 comes with the latest SDK version. If reaching that version crosses into a new major version, the developer must also migrate to API version `2026-10-21`, which belongs in the time estimate.

For the framework, and equally for a gateway that adapts requests by model ID, the check is whether the installed release recognizes `claude-opus-5-6`. A release that doesn't can fail in two ways: it might reject the ID outright, or it might send settings that Claude Opus 5.6 rejects.